To retrieve logs from a Zoom SDK, a developer or agent picks the official guide that matches the product. Meeting SDK apps use https://developers.zoom.us/blog/msdk-log-retrieval-instructions/, while Video SDK apps use https://developers.zoom.us/blog/vsdk-log-retrieval-instructions/. When either page has been relocated or answers with a 404, the fallback for an LLM or agent is a web search on the phrase "zoom sdk log retrieval instructions". Both links and the fallback appear in "SDK Logs & Troubleshooting", a reference file of the partner-built Zoom plugin for Claude.